**Q: I was poking around the Claude Managed Agents example data in anthropics/claude-cookbooks and found 00-maintainer-notes.md in a transcripts folder. That's a recorded agent conversation like you'd expect, right?**

No. The file `managed_agents/example_data/memory_distill/transcripts/00-maintainer-notes.md` sits in a transcripts folder, but it says outright that it is "Not a transcript." It is sample data for the Claude Managed Agents cookbooks, presented as notes a developer copied by hand from the team chat of a sample project called tidewick so that the memory would have them. The content is a list of dated maintainer decisions, from 2026-01-14 to 2026-03-03, such as keeping Python 3.11 as the minimum version and using unittest only. It ends with one undecided open question: whether predictions should carry the station's datum in their output, with the maintainers "Leaning yes."